**Re-engagement and Win-back Sequences Compared**

The email-sequence skill in Anthropic's Marketing plugin offers templates for eight kinds of sequence: onboarding, lead nurture, re-engagement, win-back, product launch, event follow-up, upgrade/upsell and educational drip. All eight are starting frameworks, and Claude is told to adapt their length and content to the user's goal and audience. Re-engagement and win-back both invite a recipient to return, but they differ in pace, content and expected results.

**Length.** Re-engagement uses 3-4 emails over 10-14 days. Win-back uses 3-5 emails over 30 days.

**Opening.** A re-engagement sequence begins with "We miss you" and a compelling reason to return. A win-back sequence begins with a friendly check-in that asks what went wrong.

**Middle.** Re-engagement follows with a value reminder highlighting what the recipient is missing, then an incentive or exclusive offer. Win-back explains what is new since the recipient left, makes a special offer or incentive to return, and then requests feedback even if the person does not come back.

**Ending.** Re-engagement closes on a last chance with a clear deadline. Win-back closes on a final goodbye with the door open.

**Expected results.** The skill's benchmarks for re-engagement are a 15-25% open rate, a 2-5% click-through rate, a 3-8% conversion rate and a 1-2% unsubscribe rate. For win-back, they are 15-20% opens, 2-4% click-through, 1-3% conversion and 1-3% unsubscribes. The open and click ranges start at the same points, 15% and 2%. The clearest gap is in conversion, where the top of the win-back range, 3%, is the bottom of the re-engagement range.